An engineering manager named Farid set up a bar in Claude Code showing his git branch and session cost. One morning a message appears directly underneath it. His script prints a single line, so he starts searching the code for an accidental second one.

The script is not responsible. His bar is Claude Code's status line, the row that displays the output of the shell command in the `statusLine` setting, and the message is a notification from Claude Code. For users who can run the `/notifications` command, new notifications appear below the status line. Farid can run that command, so this placement applies to him.

It is separate from where system notifications go. Outside fullscreen rendering, system notifications such as auto-updates display on the right side of the status line's row. Farid can leave his script unchanged.